Someone who wants a once-a-month look back at the time they spent with Claude opens Settings, goes to Wellbeing, and picks the recap page there. Written as a full path, the location is Settings > Wellbeing > Reflect. That last item, Reflect, was announced in beta in the Claude changelog entry of July 9, 2026.